At a logistics startup, two Homebrew users disagree. Ravi is on call and does not want a bad release of his coding assistant to disrupt his week. Sofia likes to try new versions on the day they appear and gets impatient waiting.

Homebrew carries two Claude Code casks (Homebrew packages), each tied to a different release channel. The `claude-code` cask follows the stable channel, which typically runs about a week behind and skips releases that have major regressions. That one suits Ravi:

```bash
brew install --cask claude-code
```

The `claude-code@latest` cask follows the latest channel and gets new versions as soon as they ship, which suits Sofia. Neither cask updates on its own, so Ravi runs `brew upgrade claude-code` and Sofia runs `brew upgrade claude-code@latest` to pick up new features and security fixes.